A hobbyist writer runs dinner parties where each guest plays a suspect, and she wants a language model to help draft them. Her worry is consistency: eight characters each need their own story, and a hint handed to one guest has to line up with a secret held by another. She would like to hear from someone who took that kind of project all the way to a finished product.

One Code with Claude session in London addresses this. Its URL gives the title "From idea to income: how I built an AI-powered murder mystery game business with Claude." The session description opens with the phrase "Zero to shipped" and names the first topic as "getting Claude to produce coherent multi-character narratives with interlocking clues." Both of her concerns appear in that wording: several characters kept coherent, and clues that fit together.